One screen of a chess-coaching app in Go explains openings; another lets Claude call a position-analysis function. A reviewer notices that the first unwraps nested types to print words while the second prints a field directly, and suspects a bug.

Both are correct for the Claude API Go SDK. A plain stream from `client.Messages.NewStreaming` is read with type switches that narrow an event down to `anthropic.TextDelta`:

```go
switch ev := stream.Current().AsAny().(type) {
case anthropic.ContentBlockDeltaEvent:
    switch d := ev.Delta.AsAny().(type) {
    case anthropic.TextDelta:
        fmt.Print(d.Text)
    }
}
```

The analysis screen uses the beta streaming tool runner, `client.Beta.Messages.NewToolRunnerStreaming`, which builds messages and runs tool calls. Inside its `runner.AllStreaming(ctx)` loops, no type switch is needed:

```go
for event, err := range events {
    if err != nil { log.Fatal(err) }
    fmt.Print(event.Delta.Text)
}
```

For any event that isn't a text delta, that field is empty, so such events add nothing to the output.